**When our primary model is down we fail over to Claude Haiku 5.5 mid-chat and send only the last couple of turns. Fine, right?**

Send the full history instead. If a fallback or a router moves a Messages API conversation between models and Claude Haiku 5.5 is in the mix, each request should keep carrying the whole conversation, not a trimmed tail of it.

Be aware that some model switches drop the conversation's reasoning. That means you can't assume that earlier thinking carries across every handoff, so check each switch that your failover logic can make. This item is part of the Claude Haiku 5.5 migration for every starting model, including Claude Haiku 4.5, Claude Haiku 3.5 and Claude Haiku 3.